**Q: We run Claude for Government, and I keep copying figures off the Analytics page into our own spreadsheet. Is there a way to pull them programmatically?**

Yes, with the Analytics API. It is a read-only HTTP API in Claude for Government that returns your organization's token usage and estimated cost. You can break the figures down by day, hour, member, product, or model. They come from the same metering as the Analytics page.

The API is meant for organization owners and for teams who need usage and estimated cost in their own tools, which is your case. It is currently in beta and is off by default, so it has to be turned on in the organization admin portal before it answers requests.